A customer outside the United States may see a different price, currency, and tax treatment for the Claude Team plan than the US dollar figures in Anthropic's examples, because all three depend on region. Anthropic can change prices and plans at its discretion as well. To find the current price for a given location, the place to look is claude.ai/upgrade.